Suppose an inventory assistant has several tools but its backend handles only a single tool call at a time. From October 3, 2024, the Claude API offered a way to hold Claude to no more than one tool by disabling parallel tool use. The developer adds a boolean to the request's `tool_choice` field:

```
disable_parallel_tool_use: true
```

That setting, named `disable_parallel_tool_use`, belongs within `tool_choice` itself.